An application server that wants to use the tools of an MCP server, for example tools that fetch data from GitHub, needs something to carry its requests across and bring the answers back. In the Model Context Protocol (MCP), that role belongs to the MCP client. The client lives inside the application server and gives it a way in to the full set of tools that the MCP server offers.